A Claude plugin's own page reports the result after you select **Publish to org** in a Team or Enterprise organization. It shows one of three states for the submission to the organization's library: waiting for review, denied, or published. During the waiting state the page also lets you withdraw the submission.